**`isPlaced`, `reason` and `unasked below` in a `$.ui.open` result**

The result of a Claude Code mod's `$.ui.open` call, which opens a pane, explains why no pane appeared. If `isPlaced` is `false`, the opening words of `reason` give the cause. One such opening is `unasked below`, which has two fixes: open the pane from a command or a button, or use a wider terminal. Another is `no-surface`, meaning nothing is attached to draw on.